A busy agency account director wants the brand search to cover written documents only, leave sales call transcripts out, and look first at one folder she trusts. She dreads a long intake form.

The Brand Voice plugin's discover-brand skill includes a scope check just before discovery launches. Claude is told to confirm three things with the user: which platforms to search, with all connected platforms as the default; whether to include conversation transcripts from Gong and Granola or just documents; and any known locations to prioritize. All three of her wishes fit into that check. The skill also limits its length, instructing Claude, "Keep this brief — one question, not a questionnaire." She can name her folder and ask for documents only in a single reply.